For a catering quote tool, a Python developer keeps an order layout with rules attached, such as a smallest allowed guest count. He has been deleting those rules by hand and retyping them as notes on each field before asking Claude to fill in orders.

The `anthropic` Python package does that job with `transform_schema()`. Claude's structured outputs make a response follow a JSON schema, but the Claude API doesn't support every constraint; `minimum` is one example. `transform_schema()` moves the unsupported constraints into field descriptions. He runs the schema through it before sending, and can edit the result if it needs adjusting:

```python
from anthropic import transform_schema

schema = transform_schema({
    "type": "object",
    "properties": {"guests": {"type": "integer", "minimum": 10}},
    "required": ["guests"],
    "additionalProperties": False,
})
output_config = {"format": {"type": "json_schema", "schema": schema}}
```

That `output_config` then goes to `client.messages.create()` with a supported model such as `claude-opus-5-6`.